OpenTelemetry for the Claude Platform is Anthropic's generally available tracing feature for Claude requests. Its stated purpose is to let developers trace those requests in the observability platform they already use, meaning the tool where a team inspects traces from its software. Anthropic's changelog describes the benefit in these words: "so you can trace Claude requests in the observability platform you already use."